**Q: Is there a quick way to test whether my compaction summaries keep the facts I need?**

Use probes, as the Claude Cookbook did on March 20, 2026. Each probe is a `(question, answer_key, expected_survive)` tuple. Mix high-level facts you expect to survive with obscure specifics you expect to lose, then match against the summary from the Claude API's `compact_20260112` context edit (beta `compact-2026-01-12`). In Python, with `summary_text` holding that summary:

```python
COMPACTION_PROBES = [
    ("Shortest-lived vertebrate used in aging research?", "killifish", True),
    ("Table A7 clock ratio, liver under DR?", "0.72", False),
]

results = []
for question, answer_key, expected_survive in COMPACTION_PROBES:
    survived = answer_key.lower() in summary_text.lower()
    results.append((question, answer_key, expected_survive, survived))

hl_survived = sum(1 for _, _, e, s in results if e and s)
ob_survived = sum(1 for _, _, e, s in results if not e and s)
```

Compare each count with its group's total.